`always_ask` and `auto` are the two permission policies in Claude Managed Agents (beta) that can produce a tool call with `evaluated_permission: "ask"`. A call under `always_ask` receives that value because of the policy itself. Under `auto`, it appears when no determination was reached for the call. In both cases the call is paused and remains so until the client sends its decision, which in the TypeScript SDK is a `user.tool_confirmation` event sent with `client.beta.sessions.events.send`.